A model can be gone from the Claude API yet still reachable on a partner-operated platform, since partners decide their own retirement schedules. Amazon Bedrock (`bedrock-runtime`) shows this: it offers, with deprecated status, a model that Anthropic-operated platforms retired on November 30, 2026. That model is Claude Sonnet 4.5. Deprecated status means that it works but isn't recommended anymore.